A retired teacher named Rosa uses Claude Free to draft chapters of a family memoir. She has been hunting through the app for a switch that would scramble her writing so that it stays unreadable both on its way to Anthropic and once it is saved.

She does not need to find one. For Anthropic's consumer products, such as Claude Free, Pro and Max, data is encrypted automatically. The encryption covers two states: in transit, meaning while the data is moving, and at rest, meaning while it is stored. Rosa's chapters are therefore protected both as she sends them and afterward. The same automatic encryption applies when someone with a Free, Pro or Max account uses Claude Code.